**Reading the error `must be one plain email address` in self-hosted Managed Agents**

The text `must be one plain email address` in a server log message means that a self-hosted Claude Managed Agents server rejected the form of an email address in its settings. The accepted form is `local@domain`. Strip any display name so that only the address remains, and restart the server afterward.